# Memo to a teammate taking over our multi-cloud Claude deployments

You are inheriting workloads on several clouds, so here is what changed per platform in October 2026.

Claude Haiku 5.5 (`claude-haiku-5-5`) arrived on October 7, 2026 on five channels at once: the Claude API, Claude in Amazon Bedrock, Claude Platform on AWS, Claude Models on Google Cloud (Google managed), and Claude in Microsoft Foundry. Notice that two of those are AWS offerings with different names. Check which one a release note means before you act on it.

Shared availability did not make the requests identical. Computer use on Claude Haiku 5.5 takes a different tool version depending on where the call goes:

- On the Claude API and Google Cloud, use the `computer_toolset_20260801` toolset.
- On Amazon Bedrock, use `computer_20251124`.
- The older `computer_20250124` returns a 400 error on this model, so remove it from any Claude Haiku 5.5 configuration.

For the Azure side, October 15, 2026 is the date to know. Fast mode for Claude Opus 5.5 became available on Claude in Microsoft Foundry that day, for deployments hosted on Azure. The same release gave Claude Opus 5.5 a default fast mode rate limit in the Start, Build, and Scale usage tiers.

On AWS, scheduled deployments for Claude Managed Agents became available on October 14, 2026. That announcement named Claude Platform on AWS, which is a different channel from Claude in Amazon Bedrock.

I keep the tool version in per-platform configuration so that the Bedrock value never reaches a Claude API request.